**Where's the switch for the project tags API?**

*I've been clicking around our Claude Enterprise admin settings for ages, looking for a toggle that enables project tags in the Admin API. I assumed every beta had to be activated first. What am I missing?*

There's no toggle to find. A Claude Enterprise organization that is eligible for this beta already has access to the Admin API for project tags, with nothing to turn on.

Project tags are labels on claude.ai projects, such as `cost_code` set to `CC-4410`, that classify usage and cost. Some setup still comes before tagging: an organization owner creates the tag key, meaning the category you report on (`cost_code` here), on the tags page in claude.ai. That step creates a category, and access itself depends on your organization's eligibility.